**Q: If we turn on retention to use a covered Claude model, can Anthropic employees just browse our conversations?**

No. For data kept under the covered-model policy (30-day retention for Mythos-class models and similar designated models), the default is that no Anthropic personnel can read the retained conversations.

Human review is possible only through a controlled access path, for example when Anthropic's automated trust and safety systems flag content for potential harm. Just a small set of approved reviewers may carry out such a review. Each instance of access is written to a tamper-proof log, and the reviewers themselves are unable to suppress or alter its entries.